A CNC programmer sees three sources of time for one job: hours booked on closed jobs that carry a warning flag, hours from the confirmed design, and a cycle time built on feeds from the software's library. She asks which one carries the most weight.

The quote-build skill in Claude for Manufacturing ranks hours on a four-rung ladder: current routing, closed-job actuals, geometry-derived hours from the confirmed estimate, and first principles. Actuals flagged `probable_standard` never outrank rung 3, so her flagged closed-job hours cannot be placed above the geometry-derived ones. Library feeds (`fusion_default`) count as rung 4 and are labelled "library defaults, not plant data."

Whichever rung supplies the time, setup and run hours are carried separately at every rung, so she will see two figures for an operation rather than one combined number.